Tomasz keeps the accounts at a small software firm, and a developer has asked him to review how charges for Claude requests are attributed. He wants to know what settings exist for saying who pays for a given request.

Two types in the Claude platform's beta Messages API deal with this. The first, `BetaBillTo`, states who is billed for a request, and it accepts one of two string values:

```
BetaBillTo = "self" or "user_profile"
```

Only `"self"` and `"user_profile"` are listed. The second type, `BetaBillingPolicy`, is an object rather than a string, and it declares which organization is billed for the request. When Tomasz goes through the developer's code, he can tell them apart by their form: `BetaBillTo` is a two-value choice about who is billed, and `BetaBillingPolicy` is an object about the billed organization.